Lena is on call for her company's Claude apps gateway. During the last database outage, she had to scroll through many warnings, and some of them came only from clients that had dropped their connections.

Claude Code 2.1.334 improved the gateway's logs in three ways. The gateway writes fewer warnings when Postgres or an upstream is down. It writes no warning when a client disconnects before the reply starts. It also includes the model in the audit rows of some refused requests.

After upgrading, Lena can expect a quieter log during an outage, though warnings are reduced in that case and not removed. When she investigates a refused request, she can check its audit row for the model, bearing in mind that only some refused requests' rows carry it.